**Q: The Cloudflare plugin in the Claude marketplace only has Skills for Workers, right?**

No. Workers is one of six areas. According to its listing on claude.com, the Cloudflare plugin provides Skills for the Cloudflare developer platform that cover Workers, Durable Objects, the Agents SDK, MCP servers, the Wrangler CLI (a command-line interface) and web performance. Someone whose project involves Durable Objects or the Agents SDK, or who wants guidance on Wrangler, is working within the range of topics that the plugin's Skills are listed as covering.